Continuous traffic, meaning Claude API requests that arrive no more than the cache TTL (time to live) apart, is a case for skipping prompt cache pre-warming. The first real request writes the cache entry, and every subsequent request hits it. A separate `max_tokens: 0` warm call on top of that steady stream is a pure extra write, so it should be left out.